**Where evaluation data and sustainability metrics belong**

Evaluation data and sustainability metrics should lead when charts are meant for the people who review grants. A nonprofit that uploads its program statistics to Claude and plans to share the output with a funder's grant officers can ask for exactly that focus, for example: "Build these charts around our evaluation data and sustainability metrics." Among the audiences for Claude-built program visualizations, which also include board members, major donors, and staff and volunteers, grant officers are the group that needs this content.